**The agents-md mod in Claude Code**

agents-md is a mod, meaning a Claude Code plugin whose behaviour lives in a hooks module, and it ships inside Claude Code. It reads `AGENTS.md` files as project instructions in the same way Claude Code reads `CLAUDE.md`. A single option named `instructionFiles` controls it. The option takes one of four values: `claude-md`, `claude-md-or-agents-md`, `claude-md-and-agents-md` or `managed-only`. When nothing has been chosen, the plugin uses `claude-md-or-agents-md`, which is the default.